**AgentMail: email inboxes for AI agents**

AgentMail appears in the Claude marketplace as a connector, under the tagline "Email inboxes for AI agents." Its purpose is to give an AI agent an email inbox of its own. With the connector added, an agent can set up a dedicated inbox on the fly, and so can a person working in Claude. From that inbox it can send, receive, reply to and forward email, with full thread context, drafts and attachments. Every one of these actions happens through tool calls, meaning requests to named tools that the connector provides.

The listing draws a line between AgentMail and traditional email APIs. Those APIs, it says, were built for one-way notifications, whereas AgentMail is built for two-way conversations. In the listing's account, an agent can read a thread that arrives, understand it and answer in context, "just like a person would."

From that design the listing derives a larger claim: email becomes "a first-class communication and identity channel for agents." It names three uses that follow. Agents can sign up for services, they can coordinate with people, and they can talk to other agents.

The connector exposes its capabilities over MCP, the Model Context Protocol, and the listing sorts them into six groups. Inboxes are the mailboxes that agents own. Messages are individual emails, and threads are the full conversations. Search is full-text and covers both threads and messages. The remaining two groups are drafts and attachments.